A support engineer is looking at a ticket about a spinner that never stops. The host application called a tool on a Model Context Protocol (MCP) server, received a few status updates, and then heard nothing. Nobody can say whether the job is still running or was lost.

This gap motivated MCP tasks. SEP-1686, created on 2025-10-20, observed that tool calls at that time could carry a progress token so that hosts received updates through notifications, but a client had no way to explicitly request a call's status. A call could be dropped on the server without the client knowing whether a response or notification would ever arrive. The proposal's answer was a task ID for querying state, on servers that support tasks. The feature shipped as experimental in the `2025-11-25` specification; the draft specification moves it to the `io.modelcontextprotocol/tasks` extension.